In a Java back office for an airline crew-rostering assistant, a developer pulled all customers in one call and mapped an empty value to "not approved." A carrier that everyone knew was approved got that label too.

The empty value says nothing about approval. When a platform lists user profiles on Claude Platform, `programs.efs`, the field that reports a customer's Enterprise Frontier Safeguards (EFS) status, comes back as `null`. Java presents that as `Optional.empty()`, Python and Rust as `None`, and Ruby as `nil`.

EFS status appears when a single profile is retrieved:

```
GET /v1/user_profiles/uprof_011CZkZCu8hGbp5mYRQgUmz9
```

The back office needs one `GET /v1/user_profiles/{id}` request for each carrier whose status it shows. That response gives `pending`, `active`, or `rejected` in the `status` field of `programs.efs`, and the label should be derived from it and never from the list.